Who paused an agent determines who can bring it back in self-hosted Claude Managed Agents. Consider a developer who isn't an administrator but is able to update an agent. That developer can pause the agent and resume it afterward. The same developer can't resume the agent when the pause came from an administrator or from risk detection, the feature that reviews sessions for risky acts, since an administrator must do that. Risk detection pauses agents through automatic pause, which only an administrator can turn on.